`BetaSpendLimit` is the object that represents a spend limit in the Claude API's beta organization endpoints. It describes a configured cap on metered spend, and each object covers one scope and one period. The Get Spend Limit endpoint, `GET /v1/organizations/spend_limits/{spend_limit_id}`, returns this object. In that endpoint's example response, the scope is a user (`"type": "user"`) and the period is `"daily"`.